# Briefing: "Who changed our organization?" answered from the Compliance API Activity Feed

When an admin notices a change, the `actor` object on the related activity narrows the source. These are the candidates.

**An admin working by API.** Managing users, invites, workspaces, or API keys with an Admin API key yields `admin_api_key_actor` and an `admin_api_key_id`. The same key appears as `api_actor`, with `api_key_id`, when it calls the Compliance API. That type is shared with Compliance Access Key calls and with Claude API requests made using a customer-issued key.

**The identity provider.** `scim_directory_sync_actor` means Okta, Microsoft Entra ID, JumpCloud, or a similar provider pushed the change through SCIM directory sync. Read `directory_id`, `workos_event_id`, and the nullable `idp_connection_type` (for example `AzureSCIMV2` or `OktaSCIMV2`).

**Anthropic.** `anthropic_actor` shows Anthropic acting on the organization, for example through internal tooling; its `email_address` is always `null`. `system_actor` shows automated background processing with no user or customer credential, and its `service` names the process when known and can be null.

**A signed-in user, probably.** `user_actor` covers claude.ai and Claude Console users, yet processes that Anthropic runs on a user's behalf can be recorded under that user as well.

**Someone not yet signed in.** Steps such as `sso_login_initiated` use `unauthenticated_user_actor`, with the address in `unauthenticated_email_address` rather than `email_address`.

**No entry at all.** `claude_organization_settings_updated` captures changes that someone saves, including a retention policy edit, which appears as a `data_retention_periods` update. If Anthropic changes a setting's default, no activity is written. Call Get effective organization settings to see the value now in force.